Provider and deployer are two of the EU AI Act roles that the ai-governance-legal cold-start-interview skill walks through when a user is unsure which applies. In the skill's explanation, a provider develops an AI system, or has one developed, and places it on the EU market or puts it into service under its own name or trademark. A deployer uses an AI system under its own authority, other than for personal non-professional use. The skill notes that deployer is the role most often found inside companies.